**Two users sent me Claude Desktop notices from SSH remote sessions. One says "turn on SFTP", the other "see why SFTP doesn't start". Same fix?**

They call for different steps. For "turn on SFTP", enable `Subsystem sftp` in that server's `sshd_config`, then reload the SSH server.

"See why SFTP doesn't start" needs diagnosis first. Open a terminal on the user's device and run `sftp` against the same host that Claude Desktop connects to. That shows what is stopping SFTP, and you then correct it on the host.

In both cases, have the user quit and reopen Claude Desktop and begin a new session. That restores previews, file attachments, the Changes pane, and the plugins copied from their computer.